**My dry run shows barely any thinking in a capture I recorded purely to test our harness on Claude Fable 5.2. What knob helps?**

Record it again with `output_config.effort` raised, which on Claude Fable 5.2 means `"max"`:

```json
{"output_config": {"effort": "max"}}
```

Driving the conversations with tasks that need reasoning works too. Either way the assistant turns end up holding thinking blocks, which gives the Claude API's preserved-thinking check (the match between a replayed block and the conversation before it) something to verify. This applies to captures made specifically to test the harness. Keep everything else, including the system prompt, the tools and the history handling, as production sends it.